After years of building dashboards by clicking through menus, a logistics engineer joins a company whose reporting lives in text files, and he wonders how such a project fits together. The company uses Rill. According to the listing for the Rill plugin in the Claude marketplace, Rill is a code-first business intelligence (BI) tool in which projects are built from YAML and SQL resources organized as a declarative DAG, that is, a directed acyclic graph. So the files he sees are the project itself: YAML and SQL resources arranged in that graph. The listing names the resource types as models, metrics views, canvas dashboards, explore dashboards, connectors and themes. To learn the layout with an agent's help, he can use the plugin's rill-development skill, which covers project structure and development patterns.